**Q: I finished setting up the privacy-legal plugin from claude-for-legal, and now I want to tweak one setting. Do I have to sit through the whole setup interview again?**

No. The privacy-legal plugin in Anthropic's GitHub repository anthropics/claude-for-legal has a skill named `customize` for this purpose. It changes one thing in your privacy practice profile, the configuration that the cold-start interview (the plugin's first-run setup) builds, without re-running that interview and without hand-editing YAML. You run it as a slash command:

```
/privacy-legal:customize
```

The command takes an argument, which can be either the name of a profile section or a description of what you want to change. Its argument hint reads `[section name, or describe what you want to change]`.